**Learning interactively what Claude can do**

A person looking for a hands-on way to learn Claude's capabilities had two options, according to an expected answer in the Claude Cookbook's RAG (Retrieval Augmented Generation) guide of July 2, 2024. One option featured a prompt generator tool, and that was the Developer Console. The other option was the Claude Cookbooks. Both had to appear for a response to that test question to count as complete.